**Android Firefox, Android 10 and Chrome 112**

A phone running Firefox for Android cannot count on support, since that browser is built on the GeckoView engine and is explicitly listed as not supported. For other Android browsers, most of which are Chromium-based, the operating system and Chrome versions decide what works: full support begins with Android 10, and 720p in landscape mode begins with Chrome 112. The partner-built Zoom plugin for Claude gives these rules in its browser support reference for the Zoom Meeting SDK for Web.